**What happens when only one side supports an MCP extension?**

*I thought a mismatch in Model Context Protocol extensions always meant the connection fails. True?*

Not always. SEP-2133 (the MCP extensions proposal, created 2025-01-21) sets a rule it calls graceful degradation, and the duty falls on the party that does support the extension. That party MUST do one of two things: revert to core protocol behavior, or, when the extension is mandatory, reject the request with an appropriate error. Rejection is therefore tied to mandatory extensions, and otherwise the exchange continues on the core protocol. Each extension SHOULD also document the fallback behavior it expects. SEP-2133 records the accepted design, and the current MCP specification is the authority on later changes.